An internal dashboard at a drone manufacturer shows what was said in sessions that ran on engineers' laptops. One morning the session list loads normally, yet opening any session fails with a 503. The developer suspects a bug in his fetch loop.

This pattern matches how the Compliance API behaves on Claude Enterprise with a customer-managed encryption key (CMEK). Local session transcripts, which come from sessions on users' machines, are encrypted with the organization's key. When that key can't be used, the messages endpoint answers with 503 Service Unavailable in place of transcript content. Session metadata continues to be listed, which explains the healthy list view.

He should check whether the key is usable before rewriting the loop. The dashboard can also handle the case directly by keeping the metadata on screen and marking the transcript unavailable when the messages endpoint returns 503.